**Q: My Ruby process has to reattach to a Claude Managed Agents session that's still running. How do I go back to live events without handling duplicates?**

Open the stream before doing anything else, so that it buffers new events. Then list the session's history, record each past id in a `Set`, and read the live stream while skipping ids you have already recorded:

```ruby
require "set"

stream = client.beta.sessions.events.stream_events(session.id)

seen_event_ids = Set.new
client.beta.sessions.events.list(session.id).auto_paging_each { |past| seen_event_ids << past.id }

stream.each do |event|
  next if seen_event_ids.include?(event.id)
  seen_event_ids << event.id
  puts event.type
end
```

Each new id joins the set on arrival. The set only deduplicates, so you still need to answer any paused tool call in the history that has no confirmation and no result.